**Request path on Google Cloud's Agent Platform and Amazon Bedrock**

Claude Desktop on third-party (3P), when configured for Google Cloud's Agent Platform or Amazon Bedrock, sends inference requests directly from the user's machine to the regional endpoint you configure. Conversation data goes only to that endpoint, to local disk, and optionally to your configured OpenTelemetry collector. Enabling SSH remote sessions adds a remote host that receives, sends and stores those sessions' content, and remote MCP servers you configure also receive data. On Google Cloud's Agent Platform, turning on data sharing for a Claude model gives Anthropic access to that model's prompts and responses.